A museum's audio-guide backend, written in Python, drafts exhibit descriptions with Claude. It already has a function, `fetch_okta_token`, that calls Okta's `/v1/token` endpoint and returns the token as a string. The developer was about to write her own code to swap that token for Anthropic access.

The Anthropic Python SDK does the swap through Workload Identity Federation, which exchanges an Okta JWT for a short-lived Anthropic access token. She passes the function itself to `WorkloadIdentityCredentials`:

```python
import os
import anthropic
from anthropic import WorkloadIdentityCredentials

client = anthropic.Anthropic(
    credentials=WorkloadIdentityCredentials(
        identity_token_provider=fetch_okta_token,
        federation_rule_id=os.environ["ANTHROPIC_FEDERATION_RULE_ID"],
        organization_id=os.environ["ANTHROPIC_ORGANIZATION_ID"],
        service_account_id=os.environ["ANTHROPIC_SERVICE_ACCOUNT_ID"],
        workspace_id=os.environ.get("ANTHROPIC_WORKSPACE_ID"),
    ),
)

message = client.messages.create(
    model="claude-opus-5-6",
    max_tokens=1024,
    messages=[{"role": "user", "content": "Hello, Claude"}],
)
```

The IDs name the federation rule, organization, service account and workspace. Once the client is built, `client.messages.create(...)` is called as usual.